**Q: Cowork tasks need to install packages from a registry. How do we open that up? I went looking for "All domains" and can't select it.**

An Owner handles this in **Organization settings > Capabilities**. Cowork (local mode) in Claude Desktop runs shell commands in a virtual machine on the member's computer, and to let it reach other hosts the Owner does three things:

1. Turn on the **Allow network egress** toggle under **Code execution**.
2. Select a preset list of domains under **Domain allowlist**.
3. Add each domain your organization needs under **Additional allowed domains**.

As for **All domains**, that option is unavailable once the HIPAA configuration, an organization setting on Claude Enterprise plans, is applied. The Owner picks one of the other presets and adds specific domains.